A consultancy's delivery manager needs to know how many hours went into a feature and how much effort is still expected. The time tracking described for Canopy, the JIRA-like app specified in `prompts/canopy/BUILD_PLAN.md` of Anthropic's archived riv2025-long-horizon-coding-agent-demo repository, addresses both questions.

Each issue can carry a time estimate, and people log work to record the time they spent. Durations use short formats such as "2h 30m", "1d" and "3h". The remaining estimate is calculated, so nobody enters it by hand. Time also rolls up: an epic shows the total time from its child issues, which gives the manager a figure for the whole feature. For other views, time reports are available per issue, per sprint and per user, so the same logged hours can show what one ticket cost, what a sprint consumed, or what each person recorded.